**I searched the response for a `tool_result` block to show users what web search found. There isn't one. Where's the output?**

Server tools on the Claude API, which Anthropic executes, return their own kind of result block. For web search it is `web_search_tool_result`. It comes after the `server_tool_use` block (the record of the call) in the same assistant turn, and its `tool_use_id` matches that block's `id`.

One exception explains a result that is absent altogether. If Claude called one of your client tools at the same time, the response ends with `stop_reason: "tool_use"` and shows the `server_tool_use` block alone. The API runs the search once your next request returns the client `tool_result` blocks.